`approved` and `denied` differ in how much they reveal about who acted on a Claude Enterprise spend limit increase request. In the Spend Limits API, `denied` has one meaning: an admin declined. `approved` is broader. An admin may have approved the request explicitly, a different admin action may have raised the member's spend limit, or Anthropic support may have raised a spend limit on the organization's behalf. The status alone is therefore no proof of an explicit approval.